If you need to know whether `traceparent` can be propagated when tracing Claude Platform with OpenTelemetry, the answer is yes for the tracing form that uses a telemetry destination. That form also defines the rules under which delivery happens, the limits that apply and the delivery errors you may meet. Its name is API tracing, and the details are at `https://platform.claude.com/docs/en/manage-claude/opentelemetry/api.md`.